**I get back from a day of meetings to 80 unread emails. Can Claude in Outlook tell me which ones matter?**

Yes. Ask Claude for Outlook, the add-in for Pro, Max, Team, and Enterprise plans, something like "What needs me?" It reads your unread mail and attachments and splits them three ways:

- Action items for you, each with a one-line reason.
- Items Claude can handle, which you review.
- Noise, which you can archive in a single selection.

A follow-up such as "Archive all the calendar responses and newsletters" clears the clutter. Triage works only in your own mailbox, because shared mailboxes and mailboxes opened as a delegate are not supported.